After two design agencies merged, IT manager Aisling inherited a Claude organization with two identity-issuing entries. She wants to look at one, correct it, and retire the other.

These entries are federation issuers, a workload identity federation (WIF) resource in the Claude API's beta reference. A single issuer is retrieved with `GET` and updated with `POST` on the same path, while archiving adds `/archive`:

```
GET  /v1/organizations/federation_issuers/{federation_issuer_id}
POST /v1/organizations/federation_issuers/{federation_issuer_id}
POST /v1/organizations/federation_issuers/{federation_issuer_id}/archive
```

Update and archive both use `POST`, so the suffix decides which action runs. All three calls require an OAuth access token with the `org:admin` scope, which Aisling can get from `ant auth login --scope org:admin` or a workload identity federation rule. Admin API keys are not accepted.